**The `source` argument of `$.settings.read` (Claude Code mods API)**

`source` tells `$.settings.read`, a method of the mods API that Claude Code mods receive as `$`, which single settings source to read. It accepts five names:

- `user`: `~/.claude/settings.json`
- `project`: `.claude/settings.json`
- `local`: `.claude/settings.local.json`
- `flag`: what is passed with `--settings`, and the SDK's inline settings
- `policy`: managed settings

```javascript
const projectSettings = await $.settings.read({ source: 'project' })
```